**Making a PDF application checkable and trustworthy**

A PDF-based application may need its users to confirm Claude's answers against the file itself, which is verification. It may want those users to trust responses because they can see where the information originated, which is confidence. It may also aim for a reasoning process that can be seen and audited, which is transparency, and for information to be pulled from documents more carefully, which is accuracy. All four come from Claude's citations feature, which can be enabled for PDFs sent through Amazon Bedrock.